Required packages get their own line in Anthropic's checklist for Agent Skills: they should be listed in the Skill's instructions and verified as available. An Agent Skill is a bundle of instructions and scripts that Claude uses in a code execution environment, and its author should not presume what is installed there. "Use the pdf library to process the file" is a bad example because it assumes installation. Verification matters by platform: claude.ai can install packages from npm and PyPI, while the Claude API has no network access and no runtime package installation.